# Checklist: finding the retention rules before adopting a Claude API feature

A developer who adds a new Claude feature to an application can find out how its data is handled with four checks.

**Check the data processor.** Anthropic fills that role on the Claude API (`api.anthropic.com`), Claude Platform on AWS, Claude Models on Google Cloud (Anthropic managed), and Claude in Microsoft Foundry. If the application uses Amazon Bedrock or Claude Models on Google Cloud (Google managed), the cloud provider is the processor. In that case, switch to the platform's own retention and compliance documentation for the equivalent controls.

**Check the arrangement against the feature.** The Claude API has three data handling arrangements: legacy zero data retention (Legacy ZDR), HIPAA readiness, and Enterprise Frontier Safeguards (EFS ZDR, which is in beta). If your organization has one of them, look up the feature in the feature eligibility table, which shows the API features that each arrangement covers.

**Check the feature's own page.** For a feature that requires storage, that page states what is held. Where a specific time to live (TTL) applies, it gives the retention duration as well. Anthropic's commitment is to purge retained data on the shortest practical TTL, and it aims to let customers control how long their data is kept.

**Check the training rule.** This answer does not vary by feature. Data that Anthropic retains so that a feature can work is never used to train models unless the customer has given express permission.